**I'm sizing our cluster. Am I right that a single Zoom bot instance can't cover several meetings at once?**

You are. The meeting-bots guide in the partner-built Zoom plugin for Claude lists one bot instance per meeting and attributes that to an SDK limitation. Its deployment advice is to run the bots on Kubernetes with 1 pod per bot. For resources, the guide recommends allocating 2-4 GB RAM and 1-2 CPU cores to each bot. Since a bot here is a headless application that joins a meeting as a participant, ten simultaneous meetings would mean ten bot instances in ten pods, each with that allocation.